An engineering manager is asked by her team whether they may link Claude to the company's Sanity content. Before answering, she wants to see how much the link can do and which areas it touches.

The Claude marketplace listing for the Sanity connector answers with a list of 24 tools, the named operations that the connector offers. They cover six areas. Documents have tools such as get_document, query_documents and publish_documents. Schemas have deploy_schema, get_schema and list_workspace_schemas. Projects include create_project and list_projects, and datasets include create_dataset and list_datasets. Rules are covered by get_sanity_rules and list_sanity_rules, and documentation by read_docs. The names among the 24 show her that the connector is not limited to reading, because several of them begin with create, patch, publish, deploy or discard.